A seminar organizer has been handed the final document of an automated attempt on an open problem and has ten minutes to learn whether it claims a full solution. She needs to know where to look.

For runs of `/math-proof:siege`, a skill in the math-proof Claude Code plugin, the FINALIZE BRIEF fixes the layout of `proof.md`. The document states the problem's answer and gives the complete argument. A short section titled "Status" follows, saying plainly whether the main claim is fully proved and listing anything that remains a gap. A short "Other routes" section covers anything else worth recording. The brief tells the judge, the sub-agent writing the document, to be honest about gaps, because "a clearly-marked gap is worth more than a papered-over one." The organizer should turn to Status first.